**Which sign-in detail changed on our listing?**

Yuki operates her company's MCP (Model Context Protocol) server. After a teammate updated the sign-in details on its directory listing, she wants to learn what was touched and hopes to recover the old secret from a log.

Anthropic's Compliance API answers only the first part. In the activity feed at `GET /v1/compliance/activities`, an `mcp_directory_server_updated` activity with a credential action (`credential_set`, `credential_rotated` or `credential_cleared`) can include an optional `credential_types` array. It names the kinds of credential that changed: `client_id`, `client_secret`, `header` or `unspecified`. An excerpt might look like this:

```json
{
  "type": "mcp_directory_server_updated",
  "action": "credential_rotated",
  "credential_types": ["client_secret"]
}
```

The feed does not record credential values, client IDs or header names. Yuki can see that a client secret changed, but the secret itself must come from her teammate.